**Preventing permanently ended sessions on the way to 0.20.0**

Permanent loss of sessions is a possible outcome of upgrading self-hosted Claude Managed Agents to 0.20.0 without looking at what sits between the servers and the database. Find out whether a pooler handles those connections, including one built into Azure, and which mode it uses. Changing how the servers connect ahead of the upgrade is required when the answer is PgBouncer in transaction mode.